**Finding out which organization an API key belongs to**

A developer who holds an API key for the Claude API and wants details about the organization tied to that key can ask the API directly. The request is authenticated with the key in question and sent to this path:

```
GET /v1/organizations/me
```

The response describes the organization associated with the authenticated key. In the beta Organization API reference, this operation is named Get Current Organization.